**A crash at launch, then a different-looking screen**

Aiko, a graduate student, opened Claude Code yesterday and it crashed a few seconds in. Today it looks different and the conversation sits in her terminal's ordinary scrollback. She changed no settings.

Claude Code did this on purpose. When a session in fullscreen rendering, the research preview mode that draws on the terminal's alternate screen buffer, crashes before it has started successfully, the next session on that machine uses the classic renderer. Versions before v2.1.236 didn't fall back.

"Started successfully" has a precise meaning. The session must draw its first frame and then either stay up for 10 seconds or be ended by the user with `/exit`, Ctrl+C, or Ctrl+D. Aiko's crash came before that point, so it counted as a failed start. A deliberate `/exit` three seconds after the first frame would not have counted.